**`claude_code.pull_request.count` and `claude_code.commit.count`**

`claude_code.pull_request.count` is an OpenTelemetry metric that increments when Claude Code creates a pull request or merge request, whether through a shell command or through an MCP (Model Context Protocol) tool. Its companion, `claude_code.commit.count`, increments when git commits are created via Claude Code. Both are counts with no unit, and both carry the standard attributes that Claude Code attaches to every metric.